A junior developer at a recruiting firm sees the number 0 come back from a Zoom SDK call and spends a morning hunting for a fault, although the interview feature works. There may be nothing to fix. The error code reference in the Zoom plugin's "SDK Logs & Troubleshooting" document, in Anthropic's knowledge-work-plugins repository, lists 0 as "Success (NOT error!)", and its troubleshooting table advises checking the SDK docs because 0 often means success. The reference lists five numeric codes for all platforms:

| Code | Meaning |
|---|---|
| 0 | Success, not an error |
| 1 | Generic error |
| 2 | Invalid argument |
| 3 | Invalid token |
| 4 | Timeout |

Had she received a 3, the token would be invalid; a 4 would indicate a timeout.